**Q: Where does "Tool execution was interrupted before completion. Please retry." come from in Claude Managed Agents? My tools never return that string.**

The platform writes it, not your tools. In Claude Managed Agents (beta), that text appears when a `user.interrupt` event reaches a subagent's thread that is blocked on `requires_action`. The interrupt closes each pending tool call on that thread with an error tool result carrying this message.

Next, the `session.thread_status_idle` event is re-emitted with `stop_reason: end_turn`. This happens directly, and the model is not sampled, so the subagent produces no reply to the error at that point. Seeing `end_turn` here means that the interrupt ended the turn. Don't rely on an interrupt to close pending tool calls on a workflow run's thread.